**Q: My plugin relies on newer Claude Code features. Can I stop people on incompatible versions from installing or loading it?**

State a Claude Code version range in the `engines["claude-code"]` field of the plugin's `plugin.json`, meaning a `claude-code` key inside `engines`. Claude Code 2.1.323 (November 12, 2026) added this field, with two effects. First, a plugin that is outside its stated Claude Code version range is not installed, not updated and not loaded. Second, install and update pick the newest version of the plugin that fits the Claude Code version in use. A user whose Claude Code falls outside the range of your latest plugin release gets the newest release whose range does include it. Loading is covered too, so the range matters after installation as well.